**If I join all the text and split on newlines, I lose the citations. What's the better first step?**

*Python, Claude API, citations enabled, one "field: value" line per field.*

Rebuild the lines block by block so the citations travel with the text. Walk the `text` blocks in order, add each block's text to the line in progress, and open a new line at every newline character. Each line receives the `citations` of every block that contributed some of its text. This function takes the response's `content` as dictionaries:

```python
def rebuild_lines(content):
    lines = [{"text": "", "citations": []}]
    for block in content:
        if block["type"] != "text":
            continue
        for i, piece in enumerate(block["text"].split("\n")):
            if i > 0:
                lines.append({"text": "", "citations": []})
            if piece:
                lines[-1]["text"] += piece
                lines[-1]["citations"].extend(block.get("citations") or [])
    return lines
```

Splitting lines into names and values comes afterward.